An administrator of a Claude Enterprise organization who wants to pull Claude Academy enrollments through the Admin API needs a key with the right permission. The readable enrollment data includes the email addresses of members. The scope that grants this access on an Enterprise Admin API key is named `read:academy`.